The authorize request in Zoom's authorization code flow, sent to `https://zoom.us/oauth/authorize`, accepts three optional parameters, according to the zoom-oauth skill in the partner-built Zoom plugin (anthropics/knowledge-work-plugins). The `state` parameter gives CSRF protection and maintains state through the flow. The `code_challenge` parameter is for PKCE (Proof Key for Code Exchange). The `code_challenge_method` parameter takes `S256` or `plain`, and its default is plain.